A 3D-printing bureau wants an agent to prepare print-job summaries on the same workshop server that holds its slicing software. The prompt, copied from an earlier cloud prototype, still says to save results in `/mnt/session/outputs/`, and the download step finds nothing.

The bureau uses a Claude Managed Agents (beta) self-hosted sandbox, created with `config: {type: "self_hosted"}`. The agent loop stays on Anthropic's side while `bash`, file operations and code execute in a container the bureau controls through an outbound-polling worker. Such a sandbox has no `/mnt/session/outputs/`, and the worker does not upload deliverables.

Collection is therefore the developer's job. He picks an output directory under the working directory and names it by its full path in the agent's system prompt. If the working directory were `/srv/jobs`, that could be `/srv/jobs/summaries`. His own code then gathers the files from there.